**When is it safe to move members off the rollback version?** *Last week a scan withheld our org's plugin, so I served an earlier version using the Claude Plugins API. The corrected version is uploaded now. What's the final step, and when do I take it?*

Wait until the corrected version's content scan reads `pass` or `warn`, then set `served_version_id` to that version. You have to make this change explicitly. Serving the earlier version pinned the plugin permanently, so the fix is served only when someone chooses it.

Any other result means the corrected version isn't ready. If its scan is still `processing`, check again later. If it is `errored`, or `completed` with `fail` or `unknown`, resolve that first and leave `served_version_id` on the earlier version in the meantime.